**Q: Narrow Zoom scopes for creating invite links and deleting recording files?**

Both appear as examples of Granular scopes in the OAuth skill of the partner-built Zoom plugin, which lives in Anthropic's knowledge-work-plugins repository. `meeting:write:invite_links:admin` creates invite links for the account, and `recording:delete:recording_file:admin` deletes recording files account-wide.

Granular scopes follow the pattern `{service}:{action}:{data_claim}:{access_level}`. The third segment, the data claim, names the specific data type, here `invite_links` and `recording_file`. The final `admin` in each is the access level that means account-wide access.